Android developers who want an AI assistant to build their APKs, launch emulators, manage devices, automate an app's UI and analyze logs can find a plugin for those tasks in the Claude marketplace. It is an MCP server made for Android work, and its stated purpose is AI-assisted Android development. The plugin is named Replicant MCP.